What actually improved after a support team adopted a language model? A director of customer operations at an online retailer wants that answered before she requests budget. Anthropic's case study on Coinbase, the cryptocurrency exchange, lists five results that Coinbase saw with Claude. The automation rate of its customer-facing chatbot increased. Customer service handling time went down. Search relevance in its AI-powered help center improved significantly. Coinbase also gained the ability to handle thousands of messages per hour and to support several million users. These outcomes are Anthropic's account of Coinbase's experience, and they cover two kinds of gain the director may care about: quality of service in the first three items and capacity in the last two.